Bedrock streaming in `anthropic` Python SDK 1.x skips any event whose type the SDK does not recognize. In 0.x such events were yielded to the calling code along with the rest of the stream. Just one case of an unrecognized event is known, the `amazon-bedrock-invocationMetrics` frame, so that frame no longer shows up when a 1.x application iterates over a Bedrock stream.